# HTML previews for `AskUserQuestion` in the Claude Agent SDK

`AskUserQuestion` is the Claude Agent SDK tool that Claude calls to put a clarifying question to the user, along with a set of options. Ordinarily the user answers by choosing among text labels. HTML previews attach a rendered HTML fragment to an option, so the user sees the choice before making it. The TypeScript demo `ask-user-question-previews`, in the anthropics/claude-agent-sdk-demos repository, exists to show this feature.

A single `query()` option turns previews on:

```ts
toolConfig: { askUserQuestion: { previewFormat: "html" } }
```

When this setting is absent, an option carries only two fields, `label` and `description`. When it is present, options gain a `preview` field, which the demo's code reads as `opt.preview`. Claude writes a styled `<div>` fragment into that field. The SDK removes `<script>` and `<style>` tags from the fragment before the application's callback receives it.

A preview does not arrive with every option. In the demo, Claude supplies one where a picture helps the decision, as with color palettes and layout choices. It leaves the preview out where one would add nothing, as with yes/no questions and plain text picks. The demo's client therefore draws two kinds of card: one with a preview box, and one with just the label and description.